`otlpDesktopLogLevel` is an enum key in Claude Desktop's managed configuration that sets the desktop telemetry export level. Claude Desktop v1.9255.0 (2026-05-26) added it. It holds one of five values: `off`, `error`, `warn`, `info` or `debug`. That name is the MDM (mobile device management) key for plist or registry deployment, and the JSON path for local-file or bootstrap remote configuration is `otlp.desktopLogLevel`.

```json
{
  "otlp": {
    "desktopLogLevel": "<off|error|warn|info|debug>"
  }
}
```